A small policy-research firm is building an assistant that answers questions about government reports. Analysts paste in links, and the developer maintains a scraper that downloads each page, strips the markup, extracts text from PDFs, and pastes the result into the prompt. The scraper breaks often, and she would rather let the model read the link itself.

The web fetch tool on Claude Platform fits this job. Launched in beta on September 10, 2025, it allows Claude to retrieve the full content of specified webpages and PDF documents. Both of her source types are covered, and Claude gets the full content of the page or report. She can hand over the addresses that analysts specify and have Claude retrieve them with the web fetch tool in place of her scraper.